`/scaffold-commerce-agent` is one of the commands in commerce-builder, a Claude Code plugin kept in the GitHub repository anthropics/commerce-agents. It interviews the user about their stack, plays the resulting plan back, and then scaffolds a shopping agent, a merchant agent, or both on the repository's reference packages. The command is meant for a shopping or merchant agent, assistant, or chatbot that is just being started. An agent that already exists belongs to a different command, `/review-commerce-agent`. The plugin installs with:

```bash
claude plugin marketplace add anthropics/commerce-agents     # or the path of a local clone
claude plugin install commerce-builder@claude-commerce-agents
```